**Q: Here's my situation: my order adds up to a bit less than the vendor's minimum and they won't ship it. What will Claude do with that in the small-business plugin's inventory planner?**

It hands you the decision with the numbers attached. The inventory-planner skill in Anthropic's small-business plugin tells Claude to show three figures every time an order still falls short and the vendor will not ship: the excess units, the excess dollars and the excess days of stock needed to clear the minimum.

In the skill's example, an order of USD 888 faces a USD 1,000 minimum, and clearing it means one more case: 40 filters, USD 148, about 10 extra days of stock at 4.1 a day. The owner then decides. The rule is explicit: "Never silently round an order up to a vendor minimum."